**Q: When someone asks to access, delete or correct their data, which cases does the legal-response skill in Anthropic's legal plugin treat as unsuitable for a template?**

Those are data subject requests, `dsr` in the `/legal-response` command. The skill tells Claude to escalate rather than use a template when the request:

- involves a minor's data, or comes from or on behalf of a minor;
- comes from a regulatory authority rather than an individual;
- involves data subject to a litigation hold;
- comes from a current or former employee with an active dispute or HR matter;
- is unusually broad in scope or appears to be a fishing expedition;
- involves data processed in a jurisdiction with unique requirements;
- involves special category data (health, biometric, genetic).

The skill's universal triggers, which cover every inquiry category, apply as well.